A freelance translator logs his working hours in ClickUp. At the end of a long afternoon he wants to record the hours he just spent on a manual and look back at what he has already logged, ideally by writing a plain request to Claude.

Time tracking is one of the abilities of the ClickUp plugin for Claude, which the Claude marketplace describes as able to "track time through natural language commands." Among the plugin's 13 tools, meaning its named operations, two handle this work. The first, getTimeEntries, retrieves time entries, which are the records of tracked time. The second, createTimeEntry, creates a new one. The translator's wish to review earlier hours matches getTimeEntries, and recording the afternoon's work on the manual matches createTimeEntry.